**After I enable orchestration mode, will I get asked before each batch of subagents launches? Thinking about token spend.**

You shouldn't count on being asked. Anthropic's Python orchestration mode example for the Claude API grants standing consent through its `Workflow` tool description. While a system message confirms the mode is on, the description instructs the model (`claude-opus-5-6` in the example) to author and run a workflow for every substantive task by default, without asking first, and to lean toward verifying findings adversarially.

It allows solo work in just two cases: conversational turns and trivial mechanical edits. A single request can spawn many subagent conversations and multiply token usage, so reserve the mode for work that justifies the cost.